Every pod gets its own test when you want to know how a Helm-deployed MCP tunnel stack in Claude Enterprise reaches Anthropic, such as after pointing it at a forward proxy. Timing matters too: hold off until the rollout has finished and `kubectl -n mcp-tunnel get pods -l app.kubernetes.io/component=gateway` returns no old pod. For each pod name in that output, run the tunnel client's `doctor` command in the `tunnel-client` container, changing `mcp-tunnel` if your install is named differently:

```bash
kubectl -n mcp-tunnel exec <pod> -c tunnel-client -- \
  /tunnel-client doctor --config /etc/tunnel-client/config/tunnel-client-config.yaml
```